Before each recording, a podcast host wants a prep tool to dig up fresh reading on the guest's field and study the strongest piece closely. The developer has sketched a pipeline with separate find, rank, download and summarize stages.

Claude covers those stages itself when a Messages API request enables both the web search tool and the web fetch tool, which retrieves full webpages and PDFs. Send `claude-opus-5-6` a prompt such as "Find recent articles about quantum computing and analyze the most relevant one in detail", and Claude works in this order:

1. It runs web search to find relevant articles.
2. It picks the most promising results.
3. It retrieves their full content with web fetch.
4. It writes a detailed analysis with citations.

The tool list for this workflow, in Python:

```python
tools=[
    {"type": "web_search_20250305", "name": "web_search", "max_uses": 3},
    {
        "type": "web_fetch_20250910",
        "name": "web_fetch",
        "max_uses": 5,
        "citations": {"enabled": True},
    },
]
```